**Quick one: a Claude API refusal with empty content costs me nothing against my rate limit, right?**

Wrong, it counts. A refused request (HTTP 200 with `stop_reason: "refusal"`) uses up rate limit no matter when the refusal arrives.

Timing changes only what you find in `content`. If the refusal comes before any output, `content` is empty and there's nothing to keep. If it comes partway through, `content` holds whatever blocks were produced up to that point. Those blocks are incomplete, so throw them away instead of saving or showing them as an answer. Billing is a separate question from rate limits, with its own rules about which refusals are charged.